**True or false? Five claims about improving Claude's legal summaries**

**1. "Claude can be fine-tuned on any platform."**
False. Fine-tuning, which means retraining Claude on a custom dataset, is currently limited to Amazon Bedrock. AWS published a launch blog post about fine-tuning Claude 3 Haiku in Amazon Bedrock, and it carries further details.

**2. "The first step of fine-tuning is the training run."**
False. Training comes third. The sequence opens with identifying errors in Claude's summaries, moves to curating a dataset, then performs the fine-tuning, and closes with iterative improvement.

**3. "After one round of fine-tuning, the work is finished."**
False. The process repeats. Claude goes on generating summaries, the team notices where it underperformed, and those fresh examples are added to refine the model further. Through this ongoing feedback loop, the model becomes highly specialized for the team's legal summarization tasks over time.

**4. "With summary indexed documents, Claude ranks the full text of every file."**
False. Summary indexed documents is an advanced form of retrieval-augmented generation (RAG), a technique for searching document collections with an LLM. What gets ranked against the query is the set of summaries.

**5. "In summary indexed documents, Claude both writes the summaries and ranks them."**
True. Claude begins by producing a concise summary for each document in the corpus. It is then used again to rank each summary's relevance to the question being asked. A firm searching its regulatory filings for one reporting obligation would therefore call on Claude at both stages.